While porting a utility-bill lookup agent from Python to TypeScript, a developer copies the approval function and finds that the page address, read as `ctx.tab_url`, never appears.

The names differ by language. In the beta browser toolset of the Claude SDKs, used here with `claude-haiku-5-5`, the `confirm` approval callable receives a `BetaConfirmContext` describing the pending call. Python exposes the action's name as `context.member`, the input as `context.input` (convert it with `.to_dict()`), and the address as `context.tab_url`. TypeScript has `ctx.member`, `ctx.input` and `ctx.tabURL`.

```python
from anthropic.tools.browser import BetaConfirmContext
```

```typescript
import type { BetaConfirmContext } from "@anthropic-ai/sdk/helpers/beta/toolsets";

const confirm = (ctx: BetaConfirmContext): boolean =>
  ctx.member !== "javascript_exec" || ctx.tabURL !== undefined;
```

This sample refuses scripts on a tab without an address. Even with the right spelling, the tab URL can be absent, as `None` in Python or `undefined` in TypeScript, so code must handle that case.